Tomás is a contractor building an internal console for a university's Zoom account. One screen needs a button that asks Zoom to export or erase data, and another needs a log of what was asked earlier.

Both screens use one path in the Zoom Accounts API, under the Data Requests tag. The Accounts reference in the Zoom plugin for Claude (in Anthropic's `knowledge-work-plugins` repository) lists them:

```
POST https://api.zoom.us/v2/data_requests/requests
GET  https://api.zoom.us/v2/data_requests/requests
```

The `POST` creates a data request, either an export or a deletion, and its operation ID is `CreateDataAccessRequest`. The `GET` lists data request history, and its operation ID is `GetDataRequestsHistory`. An operation ID is the name the Zoom API Hub OpenAPI document gives an endpoint. Scopes are defined per operation, so Tomás checks each operation's API Hub page before coding the button and the log.